**Q: How do I tell whether a number counts as raw data when mapping to Allotrope Simple Model with Anthropic's instrument-data-to-allotrope skill? Concentration is the one that confuses me.**

Ask whether it was computed from other values in the analysis. The skill's Field Classification Guide, in the bio-research plugin, says a direct instrument reading that wasn't computed that way is the "ground truth" data and goes in the Allotrope Simple Model (ASM) `measurement-document`.

Its fields include `absorbance` (0.523 AU), `fluorescence` (12500 RFU), `total-cell-count` (2.5e6 cells), `peak-area` (1234.5 mAU·min), `retention-time` (5.67 min) and `cycle-threshold-result` for a Ct value (24.5). A measured concentration goes there too, as `mass-concentration` (1.5 mg/mL). A concentration derived from a standard curve is different: the guide treats it as a `calculated-result` under `calculated-data-aggregate-document`.